**`rate_limit_error`, `overloaded_error` and `api_error` in Managed Agents**

Claude Managed Agents endpoints (beta) can return these three values in the inner `error.type` field:

- `rate_limit_error` has status 429 and means too many requests were made. The rate limit headers give the timing for a retry.
- `overloaded_error` has status 529 and means the service is temporarily overloaded. Retry with backoff.
- `api_error` has status 500 and means an internal server error occurred.